Version 2.1.326 is the minimum Claude Code release for seeing a mod's panes, bands, and other drawings in a self-hosted environment. When a mod (a plugin that changes how Claude Code looks and behaves) draws nothing visible in such a session, check which release is installed inside that environment. It needs to be Claude Code v2.1.326 or a later one.